Who provides `agent_toolset` results when a Claude Managed Agents (beta) session runs in a `self_hosted` environment? The responsibility belongs to your integration. Using the CLI or the SDK helpers covers it, because both provide the results automatically. The user event involved exists for self-hosted sessions and no others, and its type string is `user.tool_result`.